The head of sales at a software company wants to hear how his reps and the marketing team use Claude, without bothering engineering. Leila, the company's Claude Admin, had planned to assemble an email list by hand.

Claude's surveys feature handles the targeting. When Leila creates a survey at Analytics > Surveys, she chooses an audience: all members, or one or more groups. Groups are the means of narrowing a survey to a department or team, and several can be selected at once, so she picks the group matching sales and the group matching marketing. Clicking "Manage groups" opens her organization's group settings.

Surveys are short in-product questions whose answers go to admins. They are in beta for Enterprise plans, and organizations with customer-managed encryption keys (CMEK) can't use them while the beta lasts.